# A pairing session on braces and quotes in `ant` commands

Two developers were reading scripts that call `ant`, the CLI for the Claude API.

**Junior:** The value of `--model` here has braces but no quoted keys. Is `'{id: claude-opus-5-6}'` a typo for JSON?

**Senior:** It's valid. Structured fields take a relaxed YAML-like syntax, in which keys go unquoted and strings may or may not have quotes. Strict JSON works too. Scalar fields, such as `--title` on `ant beta:sessions create`, are plain flags.

**Junior:** How do I give a beta agent two tools, then?

**Senior:** Repeat the flag. Each `--tool`, and likewise each `--event`, appends a single array element:

```bash
ant beta:agents create --name "Research Agent" \
  --model '{id: claude-opus-5-6}' \
  --tool '{type: agent_toolset_20260401}' \
  --tool '{type: custom, name: search_docs, description: Search the documentation, input_schema: {type: object, properties: {query: {type: string}}}}'
```

**Junior:** This Messages API call does quote one of its values:

```bash
ant messages create --model claude-opus-5-6 --max-tokens 1024 \
  --message '{role: user, content: [
    {type: document, source: {type: base64, media_type: application/pdf, data: "@./scan.pdf"}},
    {type: text, text: "Extract the text from this scanned document."}
  ]}'
```

**Senior:** `"@./scan.pdf"` is a file reference, a path prefixed with `@` and wrapped in quotes. The CLI replaces it with the PDF's contents, which is how you send a PDF from the command line.

**Junior:** And the quotes in `<<'YAML'`?

**Senior:** Those belong to a heredoc, a handy way to feed multiline YAML to stdin, for example `name`, `model`, `system: |` and `tools` after `ant beta:agents create <<'YAML'`. Quoting the delimiter stops variables in the body from being expanded.